# Worked example: recovering Claude Science app work from a server

A researcher ran the standalone Claude Science app on a lab server, launched with `--data-dir`. Her app access ended while a job that Claude had sent over SSH was still running on the lab's cluster. She can't add her chats at claude.ai/move-claude-science yet, and she's allowed to use Claude Code with them.

**The chats.** The app must be fully quit first, so on the server she runs:

```text
claude-science stop
```

She starts Claude Code on the same server and pastes the export prompt. Because she used `--data-dir`, she also adds her data folder's path to it, as she would have with `--config`.

```text
Export all my Claude Science app chats from the operon-cli.db files in ~/.claude-science/orgs, and in the data_dir of ~/.claude-science/config.toml if it has one, to Markdown in a new folder, and copy my saved files there under the names they have in the app, if my disk has room for them. Work from copies, including any -wal files, and don't change the originals. On Windows, you can read them with the built-in winsqlite3.dll.
```

**The job.** Losing app access didn't cancel it. SSH jobs continue until they finish or hit their time limit, but nothing carries their results into Claude automatically. She needs the app's scratch directory on the cluster. The common locations are `$SCRATCH`, `$WORK`, `/scratch/$USER`, `~/scratch`, and `~/.claude-science-scratch`, and hers turns out to be `~/scratch`. After the job completes, she logs in and runs:

```text
ls -lt ~/scratch/.claude-science/jobs/
```

The listing shows one folder per job, ordered with the latest change at the top. She copies the results from that job's folder. The same steps retrieve files over about 100 MB that stayed on the cluster.